Trimming an IAM role down to essentials, the administrator for a film-festival scheduling tool reaches four AWS KMS permissions and wonders which can go. The role belongs to the engineer who will connect the company's encryption key to a Claude workspace.

Three of them have to stay. With customer-managed encryption keys (CMEK) on Claude Platform on AWS, the IAM principal that signs in to the Claude Console attaches a key only if it has `kms:DescribeKey`, `kms:Encrypt` and `kms:Decrypt` on the key. Attaching also takes `aws-external-anthropic:UpdateWorkspace` or `aws-external-anthropic:CreateWorkspace`.

The fourth, `kms:ListKeys`, is the removable one. Paired with `kms:DescribeKey`, it lets the engineer pick the key from a list, and that step is optional. If the engineer doesn't want the list, the administrator drops `kms:ListKeys` and keeps the other three.